A comment in an auction catalog tool's Java code reads "no reasoning step here, we just need a lot description." It was written for Claude Opus 4.7, and the request below it holds only a model, a token limit and a message. The team now plans to point it at Claude Opus 5 and asks whether the comment stays true.

It does not. On the Claude API, omitting `.thinking(...)` meant no thinking for Claude Opus 4.7 and Claude Opus 4.8. Claude Opus 5 has thinking on by default, so the unchanged request runs adaptive thinking, where Claude decides when and how much to think. The result is equivalent to adding this line:

```java
.thinking(ThinkingConfigAdaptive.builder().build())
```

Keeping the old behavior on Claude Opus 5 takes an explicit `ThinkingConfigDisabled`. That model accepts it only at effort `HIGH` or lower and returns a 400 at `XHIGH` or `MAX`.